**To mount a second repo in Claude Managed Agents, can I turn `url` into an array and set the token once?**

No, you add a second entry. A single session can mount multiple GitHub repositories, and each one is its own `github_repository` item in the session's `resources` array. Every item carries its own `url`, `mount_path` and `authorization_token`, so the token is written in each entry even when the value is the same.

In the Anthropic PHP SDK:

```php
$resources = [
    [
        'type' => 'github_repository',
        'url' => 'https://github.com/org/frontend',
        'mount_path' => '/workspace/frontend',
        'authorization_token' => 'ghp_your_github_token',
    ],
    [
        'type' => 'github_repository',
        'url' => 'https://github.com/org/backend',
        'mount_path' => '/workspace/backend',
        'authorization_token' => 'ghp_your_github_token',
    ],
];
```

Pass the array as `resources` to `$client->beta->sessions->create`. The two repositories are mounted at `/workspace/frontend` and `/workspace/backend`.